**Haiku 5.5, Sonnet 5.5, and Opus 5.5 Under Auto: A Comparison**

Auto is the model router in Claude Enterprise. It matches each new chat to one of three Claude models according to the type of work requested. The table gives the assignments as they stood at the beta launch on December 14, 2026.

| Model | Type of work | Anthropic's examples |
|---|---|---|
| Claude Haiku 5.5 | Short, simple tasks | Summarizing an email thread, extracting data, fixing grammar |
| Claude Sonnet 5.5 | Everyday work | Drafting documents, updating records across connected apps, completing finance and accounting tasks |
| Claude Opus 5.5 | Multi-step or high-stakes work | Data analysis; strategy and planning |

These assignments are not fixed. Anthropic noted that the way Auto pairs models with tasks may change over time, including as new models become available.

Sonnet 5.5 has a second role that the other two models lack. Auto makes its pick once a specific task appears, such as drafting a document or analyzing data. When a chat begins with a general question or with a greeting like "Hi, Claude," it usually runs on Sonnet 5.5 until a task arrives.

How often each model is used differs between organizations. Anthropic says that Auto's effect on cost depends on an organization's mix of work and on the models it uses today. Where the work is more complex, the organization may see more Opus usage. Where it is simpler, Sonnet and Haiku may account for more of the usage.